The Code with Claude session with Varun (Clay), Madhav (Emergent) and Shain (CFO Silvia) has a description that opens with a claim about founders of AI-native companies. In its words, "Every AI-native founder is betting on two things at once: the product they're building and where the models will be in six months." The session is titled "Building AI-native: what three founders bet on and what they'd change".